**Finding out who uploaded a Plugin version**

The uploader of a Plugin version is reported in the response from Create Plugin Version, part of the Claude API's Plugins API for Claude Enterprise organizations (unavailable to Claude Console organizations and to those with HIPAA readiness enabled). In one sample, the uploader is described by the email `user@example.com`, the ID `user_01WxYzAbCdEfGhJkMnPqRsTu` and the type `user_actor`. Those values occupy the keys `email_address`, `user_id` and `type` of an object that the PluginVersion calls `created_by`. When no uploader was recorded, that field holds null.